Scheduled deployments in Claude Managed Agents express their timing as 5-field POSIX cron with minute granularity. The timezone is an IANA name, and daylight saving time follows the wall clock. An organization is limited to 1,000 scheduled deployments. The launch-your-agent skill's API reference gives this example of a `schedule` value:

```json
{"type": "cron", "expression": "0 7 * * 1", "timezone": "America/Los_Angeles"}
```